The Claude Security plugin, the Claude Code plugin that scans a codebase for vulnerabilities, can be removed in either of two ways. Inside Claude Code, open the `/plugin` menu and uninstall it there. From your terminal, run:

```bash
claude plugin uninstall claude-security
```

The name the command takes is `claude-security`.